A count of dropped reasoning says nothing yet about quality or token use. To put a size on the damage in a Claude API preserved-thinking migration, a team lines up three things per conversation: its eval score, its token usage, and whether it lost `thinking` blocks because earlier turns were edited. The comparison shows whether the affected conversations did worse or used more tokens, and by what margin. The drop data comes from `input_transformations`, saved per response in Arm 2 of the three-arm protocol, where the unfixed harness runs with `drop_block` enabled in the eval runner.